**The permission ask on connector-backed artifacts**

The permission ask is the approval that claude.ai requests from each viewer before a Claude Code artifact makes its first MCP connector call. An artifact is a web page published from a Claude Code session, and its live sections are the parts filled by connector data. A viewer who declines the ask still sees the page, minus those live sections. The same happens to a viewer who hasn't connected a connector the page uses. Connector calls need Claude Code v2.1.209 or later on a Pro, Max, Ultra, Team, or Enterprise plan.